Fetching the tunnel token, creating a CA and server certificate locally, and registering that CA with Anthropic can all be automated for an MCP tunnel on Claude Platform, a research preview feature. The mode that does so is programmatic access, in which a binary signs in to the Tunnels API over Workload Identity Federation. You meet that binary as the pre-install hook Job in Helm or the `setup` service profile in Compose. It ships in the `mcp-proxy` image under the name `setup`, also offers `renew-cert`, and is canonically called the setup component.